The MCP events beta in Claude Code, which lets Claude Code subscribe to events from Model Context Protocol (MCP) servers, is subject to change. Anthropic said so in the Claude changelog on December 15, 2026: "The beta may change as we learn from your feedback." Users are asked to open an issue on GitHub if something breaks or could work better.